A comparison table with more columns than anyone needs is the likely result of asking for a product comparison without saying which specs count. The way to keep it focused is to list the important ones at the start of the request, for example processor, RAM, storage, screen size, battery life and weight when the products are laptops. This advice applies to Claude in Chrome, the paid-plan browser extension, which otherwise extracts everything it finds across the product pages.